Oleh's Win32 app for remote equipment demos already shows his own camera, but the panel meant for the other participant has no code behind it yet. He needs the steps that put someone else's picture there.

With the Zoom Video SDK's Canvas API on Windows, the app subscribes a window handle (HWND) to a remote user's canvas, and the SDK renders directly to it. The Zoom plugin's Win32 pattern does this:

```cpp
IZoomVideoSDKSession* session = m_pZoomSDK->getSessionInfo();
IVideoSDKVector<IZoomVideoSDKUser*>* userList = session->getRemoteUsers();

for (int i = 0; i < userList->GetCount(); i++) {
    IZoomVideoSDKUser* user = userList->GetItem(i);
    IZoomVideoSDKCanvas* canvas = user->GetVideoCanvas();
    
    // SDK renders remote video directly to HWND
    canvas->subscribeWithView(hwnd, ZoomVideoSDKVideoAspect_Original, ZoomVideoSDKResolution_Auto);
}
```

`getSessionInfo()` on the SDK object returns the session, and `getRemoteUsers()` lists the other participants. The loop walks that list with `GetCount()` and `GetItem(i)`, takes each user's `IZoomVideoSDKCanvas*` from `GetVideoCanvas()`, and calls `subscribeWithView` with the handle, an aspect setting and a resolution setting.